**Q: I've been treating `/loop` in Claude Code as a background scheduler that keeps going after I quit. Is that right?**

No. `/loop` runs on your machine and requires both that the machine is on and that a session is open. After a restart it is restored when you use `--resume`, and even that has exceptions.

It is meant for quick polling during a session. It has access to your local files, its minimum interval is 1 minute, and it inherits MCP servers and permission prompts from the session it runs in.

For scheduled work that needs no open session, use a Claude Code Desktop scheduled task, which still needs your machine on, or a cloud scheduled task, which doesn't.